**Manual token rotation, step by step**

Manual token rotation applies to Claude Platform MCP tunnels (research preview) installed by Helm without programmatic access. Click **Rotate token** on the tunnel detail page in the Console, then run:

```bash
kubectl -n mcp-tunnel create secret generic mcp-tunnel-token \
  --from-literal=tunnel-token='eyJ...' --dry-run=client -o yaml | kubectl apply -f -
kubectl -n mcp-tunnel rollout restart deploy/mcp-tunnel
```

The old token dies at the click. Any pod restarting with it, through eviction, node drain or OOM, cannot reconnect until the Secret update and rollout are finished. Run the commands promptly, or adopt programmatic access when availability requirements are stricter.